An emergency department quality analyst has three kinds of statements in his notes: a diagnosis that was ruled out, one that was only suspected, and one that was clearly there. He needs the FHIR output to tell them apart. The clinical-note-extract skill from Anthropic's anthropics/healthcare repository labels each finding with a `presence` axis, whose values are `present`, `absent` and `possible`.

When the skill exports validated records as FHIR, `presence` fills `Condition.verificationStatus`:

| `presence` | `Condition.verificationStatus` |
|---|---|
| `absent` | `refuted` |
| `possible` | `unconfirmed` |
| `present` | `confirmed` |

His ruled-out diagnosis comes through as `refuted`, the suspected one as `unconfirmed`, and the established one as `confirmed`. The mapping is a fixed lookup on the already validated records, and no model is called to perform it.